**Troubleshooting: the refined threat model differs from the first draft**

*Applies to:* the Claude Cookbook recipe "The vulnerability detection agent" (April 22, 2026), a Python notebook using the Claude Agent SDK and `claude-opus-4-7`. It produces `THREAT_MODEL.md` in a bootstrap-then-interview session: a first draft, then a refinement using the code owner's answers. The examples below are from its sample output for the `canary` demo CLI.

**There are more threats than before.** The draft listed T1 to T7. The refined file appends four rows labelled "(new)":

- T8: social-engineering delivery, such as an email attachment
- T9: file-association or handler registration
- T10: post-exploitation blast radius
- T11: corpus/fuzzing exposure

**An "unknown" became "low".** T6 is the handling of the `argv[1]` path without canonicalization or an allow-list. Its likelihood was unknown in the draft, since it depended on the invoker's privilege. The refined model gives it low impact and low likelihood: the caller is already the user, so a path trick has no privilege boundary to cross.

**An "unknown" remains.** T9 asks whether `canary` is the registered handler for an extension or MIME type, in which case double-clicking a download would invoke it. Its impact is critical, but the agent left likelihood unknown without deployment configuration and flagged the row for the owner.

**Real bugs are rated low.** T4, the unchecked `malloc` return in `parse_alpha` and `parse_charlie`, yields only a NULL-dereference crash of a program that the user launched. T7, reading just the first 4096 bytes without warning, is also low, with the caveat that it matters once a scanner sits in front of `canary`.